**Auto-submitting an agent's first turn in Claude Code**

An agent author in Claude Code may want the first turn submitted automatically rather than typed by a person. That became possible on March 25, 2026, when Claude Code 2.1.83 shipped. The author declares it in the agent's frontmatter, the metadata block heading the file, under the name `initialPrompt`.